A procurement analyst is going through a seat spreadsheet for two subsidiaries. One is on a Claude Team plan and the other on Enterprise with a mix of seat types. Department heads want to know which employees could have Claude divide a job into threads that run side by side.

That capability is the new version of Claude projects, in public beta on both plans, and seat type matters only on the Enterprise side. Every Team seat works with Projects, so the Team subsidiary needs no sorting by seat. On Enterprise plans, Premium seats, Standard seats, and usage-based seats other than Lite work.

In the Enterprise column, the analyst marks Premium, Standard, and non-Lite usage-based seats as supported and flags the Lite seats as the exception.